A museum's audio-guide project keeps a spreadsheet of the instruction bundles uploaded for its agents: one for caption style, one for tour scripts, and perhaps others. Nobody has updated the spreadsheet in months, and the new developer doesn't trust it.

The bundles are skills on Claude Platform, and the Skills API can be asked directly. The List Skills operation is a `GET` on the base path:

```http
GET /v1/skills
```

This call takes no skill ID in its path, so it suits someone who doesn't yet know the IDs. The method matters, because `POST` on the same path is Create Skill. List Skills is also distinct from List Versions, `GET /v1/skills/{id}/versions`, which needs a skill's ID and lists the versions of that one skill.